**Rates for cached tokens when pricing usage by hand**

Cache writes are derived from a model's input price, while cache reads are looked up separately. Writing to the 5-minute cache costs 1.25 times the input rate, writing to the 1-hour cache costs twice the input rate, and the read price differs by model. On a Managed Agents thread's `usage` (beta API), the matching counts are `cache_creation.ephemeral_5m_input_tokens`, `cache_creation.ephemeral_1h_input_tokens` and `cache_read_input_tokens`. The Claude Cookbook orchestrator-pattern notebook applies these rules in its what-if calculation and relies on `usage.list_cost` for real bills.